The default of `stable_subject` is `false`, and the field matters only when `subject_claim` names a claim other than `sub` or `oid`. Both are fields of an `auth.issuers` entry, which describes an OpenID Connect issuer on a self-hosted Claude Managed Agents server. In that case, `false` makes agent tokens omit `actor_sub` and `actor_iss`. Choosing `true` confirms that the provider never changes a person's value of the claim and never gives it to someone else. The server does not check that statement.

```yaml
subject_claim: preferred_username
stable_subject: true
```